**What the recorded tokens would have cost uncached**

Take the token counts from a finished session, bill all input at the ordinary input price and leave output alone, and the result estimates the uncached cost. Applied to Anthropic's triage job, this method gave $3.70 USD for a 40-request Claude Sonnet 5.5 conversation that averaged $0.51 USD as cached, and $6.93 USD for Claude Opus 5.5 sessions at `medium` effort that averaged $1.02 USD. The ratios are 7.3 and 6.8. Both sets of sessions ran without pauses on the Claude API using prompt caching at the 5-minute duration.